Getting Claude Sonnet 5 to think took no extra setting at its launch on June 30, 2026, because adaptive thinking was on by default. Setting a fixed thinking budget by hand, on the other hand, earned a 400 error from the Claude API. The rejected form was this one:

```
thinking: {type: "enabled", budget_tokens: N}
```

That form is called manual extended thinking. Claude Sonnet 4.6 had deprecated it, and `claude-sonnet-5` removed it.